**Comparable companies in the S&P Global tear-sheet skill**

Comparable companies ("comps") are an optional input to the S&P Global tear-sheet skill (anthropics/financial-services), and they matter for Equity Research, IB/M&A and Corp Dev tear sheets. When the user supplies comps, Claude is told to query financials and multiples for each one explicitly. When none are supplied, Claude uses whatever peer data the tools return, or identifies peers from the company's sector with the competitors tool.